**New here. My Claude Sonnet 5 replies are only a line or two, but the output token numbers look bigger than the text. What else gets counted?**

Thinking is a likely cause. Thinking is reasoning the model does before its answer, and those tokens are counted in the output tokens.

Leaving a thinking setting out of the request does not rule it out; it leaves thinking at the model's default. In Anthropic's August 2026 answer-format test, a 20-issue triage job on Claude Sonnet 5, the requests carried no thinking setting, and about half of the responses included thinking. When you compare output token counts with the visible length of a Claude Sonnet 5 answer, allow for that thinking.